**Code review: rolling out a guest policy with the Claude Tag API**

A pull request uses the Claude Tag API (beta, for Claude Enterprise organizations) to send this body through Update Slack Channel for several busy channels:

```json
{"settings": {"guest_policy": {"type": "channel_only"}}}
```

**Comment 1: scope of the policy.** The description says this limits what guests get. It limits more than that. While a Slack guest is in the channel, the policy covers everyone there. With `channel_only`, Claude answers using only the Bundles attached to that channel. The alternatives are `allow`, under which Claude answers, and `restrict`, under which it doesn't.

**Comment 2: handle `400`.** An organization for which `channel_only` isn't available gets `400` from this request.

**Comment 3: running sessions.** A channel-level change can end sessions in progress. They end in the background, so the response doesn't mean they have finished ending. Making the change through Set Up Slack Channel carries the same risk. An update to the workspace ends nothing immediately, although a session in an inheriting channel can end on its next message.

**Comment 4: shared channels.** The script assumes that channels without guests are unaffected. Guest restrictions can apply with no guest present in channels shared through Slack Connect or across an Enterprise Grid.

**Comment 5: verification.** A follow-up commit proposes adding `include_inherited` to the update to get effective values back. That fails with `400`. Update and setup responses return stored values only, so verify with a separate `GET` request that sets `include_inherited` to `true`.